**Review comments on a cost estimate for a Claude eval**

The draft under review, for an app that runs Claude on Bedrock with a model-graded eval, read as follows:

> Tokens: mean per request from last month's logs. Prices: Anthropic first-party input and output rates. Duration: probably about half an hour.

**On the token source.** Old logs are the wrong basis. Estimates built from historical logs or dataset medians are routinely 2-4× off, since the eval has its own mode flags, cache state, agentic turn count and retries. Run a pilot on a handful of cases and rebuild the estimate from the `usage` recorded there, with nothing else mixed in.

**On the mean.** One average conceals how much cases vary. Please give the minimum, median and maximum tokens per case. The count is also incomplete: this eval uses a judge model, so the judge's input and output tokens must be added to the app's input and output.

**On the prices.** First-party pricing cannot be assumed for this app, because it goes through Bedrock. Get that provider's rate card. The same would hold for Vertex or any other provider.

**On the duration.** Intuition is not an acceptable method here. Clock the pilot end to end, then multiply by the ratio of full cases to pilot cases:

```
(pilot wall-clock) × (N cases / M pilot cases)
```

**If the corrected total is over budget.** The options are to move the judge to a cheaper model, to cache more aggressively, or to cut the inputs down to the cases that discriminate between variants.